**Do I always need two calls in Claude Managed Agents, one to create the session and another to send the first message?**

One call is enough. The CreateSession request in the Managed Agents beta has an optional `initial_events` array. Events placed there are sent at creation, and the agent loop starts in that same call.

```json
{
  "agent": "agent_abc123",
  "environment_id": "env_abc123",
  "initial_events": [
    { "type": "user.message", "content": [{ "type": "text", "text": "Review the auth module." }] }
  ]
}
```

The array holds at most 50 events, of type `user.message` or `user.define_outcome`. Validation is all-or-nothing, so the batch passes or fails as a whole and you won't get the valid events accepted while an invalid one is dropped.